**Decision guide: rating an issue in a brand review and choosing a follow-up**

The brand-review skill in Anthropic's marketing plugin (knowledge-work-plugins repository) has Claude assign a severity to every issue it finds in marketing content. These questions follow the skill's definitions.

**Which severity applies?**

- Does the issue contradict the brand voice, contain compliance risk, or significantly undermine messaging? Any one of these makes it **High**.
- Is it inconsistent with the guidelines but not damaging? That is **Medium**.
- Is it a minor matter of style or preference? Rate it **Low**.

**Does the issue get a rewrite in the report?**

Only the top 3-5 highest-severity issues do. For those, the skill tells Claude to give a before/after that shows the original text and a suggested revision, in the part of the report called Revised Sections.

**Is it a legal or compliance concern?**

If so, Claude lists it separately under Legal/Compliance Flags, with recommended actions.

**What happens once the review is delivered?**

Claude is told to ask which of four things the user would like next. Each matches a different need:

| If the user wants | The option Claude offers |
|---|---|
| A fully corrected draft | Revise the full content with the suggestions applied |
| The worst problems dealt with | Focus on fixing just the high-severity issues |
| More pieces checked | Review additional content against the same guidelines |
| Guidelines for later use | Help document the brand voice for future reviews |